# A conversation about syncing projects from the Compliance API

Two engineers at a Claude Enterprise organization are going over the results of a nightly job that copies claude.ai project metadata from the Compliance API.

**Priya:** One project vanished from last night's list. Another that its user also deleted is still there. Is the job dropping rows?

**Tomás:** Check `is_coordinated` on yesterday's copies. The API returns classic projects and projects in the new projects experience in a single list with the same fields. That boolean is `false` for classic and `true` for the new kind.

**Priya:** The missing one was `true`.

**Tomás:** That fits. When a user deletes a project in the new projects experience, the API stops returning the project and its files, and its sessions are deleted with it. A classic project that a user deletes stays listed with `deleted_at` set.

**Priya:** You said sessions. Don't projects hold chats?

**Tomás:** A classic project bundles chats. The new kind is one ongoing conversation in which Claude coordinates related work and starts a thread for each task. It holds remote sessions, and its `chats_count` counts those sessions, up to 5,000.

**Priya:** So our "chats" column needs a different label for those rows. What about the 404s on files? That project is still listed.

**Tomás:** In the new projects experience, each save of a file gives it a new ID, and the previous ID then returns 404. The file isn't necessarily gone. Call List project attachments again to get the current ID before the job marks anything as removed.

**Priya:** I'll store `is_coordinated` with every row and re-list attachments on a 404.